How an agent performs when it must find and call a deferred tool was not tested in Anthropic's 20-issue triage runs on Claude Sonnet 5. In those runs the two tools belonging to the agent were loaded every time and received all of the calls. The catalog of added MCP tool definitions went untouched, as did the tool search tool. The cost figures from this tool search measurement therefore reflect only the expense of carrying definitions that go unused.